**How do I check whether my MCP servers are actually up in Claude Code?**

From your terminal, run `claude mcp list`. It attempts a connection to every MCP server and prints a status for each:

- `✔ Connected` means the server started and is ready to use.
- `✘ Failed to connect` means the server didn't start.
- `⏸ Pending approval` means it's a project-scope server, one from the repository's `.mcp.json`, that you haven't approved yet.

If you're already inside a Claude Code session, type `/mcp` instead. That command puts ✔ beside each connected server and ✘ beside each one that failed to connect.